**Terminal or browser for debugging a coordinator with several subagents?**

*I figured `--web` was the same view with nicer styling.*

They differ in coverage for multiagent Managed Agents sessions. The terminal view of `ant beta:sessions connect` follows the primary thread only. That thread includes the messages passed between the coordinator and its subagents, so it can be enough when you're checking what was delegated and what came back. The browser viewer follows every thread of the session:

```sh
ant beta:sessions connect sesn_011CZkZAtmR3yMPDzynEDxu7        # primary thread
ant beta:sessions connect sesn_011CZkZAtmR3yMPDzynEDxu7 --web  # every thread
```

Choose `--web` when the problem lies in a thread other than the primary one. It serves the Console's session viewer locally from the `ant` CLI.